The Code Modernization plugin for Claude Code, listed as `code-modernization` in Anthropic's `claude-plugins-official` marketplace, stores its state in files rather than in chat. Its later commands read the brief, the intent and `PREFLIGHT.md`, and they do not depend on the conversation. A second person or a fresh session can therefore run the `status` command and continue the work:

```
/code-modernization:modernize-status <name>
```

Here `<name>` is the short label chosen for the system being modernized.